**Can I stop Claude Desktop from copying its own programs onto our SSH servers? We want to install them ourselves.**

Yes. In Claude Desktop on 3P (third-party deployments), set the boolean key `sshHostProgramsPreinstalled` to `true`. It appears as "Use preinstalled programs on SSH hosts" and has existed since version 6.6395.0. The app then runs Claude's helper only from the root-owned folder `/usr/libexec/claude-desktop-ssh`, which you fill. Claude Code comes from there too, unless a launcher on the host locates it. Neither program is uploaded.

The app refuses macOS hosts, Windows hosts and hosts you haven't prepared, and the key does not stop code run as the user. You can set it only through device management, meaning an MDM profile or the local configuration file. If no device policy can be read, the app may still upload.